# Code review: a Claude Messages API request body with four problems

A pull request adds this body for `POST /v1/messages`:

```json
{
  "model": "claude-opus-4-5",
  "max_tokens": 2048,
  "thinking": {"type": "enabled", "budget_tokens": 512},
  "metadata": {"user_id": "dana@example.com"},
  "container": {"skills": [{"type": "builtin", "skill_id": "YOUR_SKILL_ID"}]},
  "messages": [{"role": "user", "content": "Review this plan."}]
}
```

**`model`.** `claude-opus-4-5` is deprecated, as is the dated ID `claude-opus-4-5-20251101`. Both reach end-of-life on January 22, 2027, so swapping one for the other solves nothing. Please migrate to `claude-opus-5-5`.

**`thinking.budget_tokens`.** The `enabled` type is manual extended thinking, and its budget, the tokens Claude can use for internal reasoning, cannot be under 1,024. A value of 512 is too small. The budget also has to be less than `max_tokens`, which is 2,048 here, so the allowed range is 1,024 to 2,047. Thinking tokens count toward `max_tokens`; if a larger budget is wanted for more thorough analysis, raise the limit too. The accepted thinking types depend on the model, so confirm the type after changing `model`.

**`metadata.user_id`.** An email address does not belong in this field, and neither does a name or phone number. Send a UUID, hash or other opaque identifier of at most 512 characters. Anthropic may use the value to help detect abuse.

**`container.skills[0].type`.** `"builtin"` is not an accepted value. A built-in skill is `"anthropic"` and a user-defined skill is `"custom"`. The `skill_id` must be 1 to 64 characters. Leaving out `version` is allowed because it is optional; it can also be set to a specific version or `"latest"`, again within 1 to 64 characters.